**Permission modes and artifact publishing in Claude Code**

The permission mode of a Claude Code session affects whether you are asked before Claude publishes an artifact, a live page on claude.ai. Depending on the mode, a new artifact published in response to a prompt you type can go through with no permission prompt. Outside `bypassPermissions` mode, certain publishes do need your approval, such as the first publish of each artifact in plan mode. In auto mode, those cases get the classifier's review instead.